# Timeline of one approved custom tool call in Claude Managed Agents

This trace follows a `run_tests` custom tool through a simple streaming loop written with the TypeScript SDK's beta `client.beta.sessions.events` methods. A custom tool is one that the client runs on the agent's behalf.

1. **The stream opens.** The client calls `await client.beta.sessions.events.stream(session.id)` before it sends the `user.message`, then reads with `for await (const event of stream)`.
2. **The call arrives.** An `agent.custom_tool_use` event shows up with an `id`, a `name`, an `input` and an `evaluated_permission`. The last field is allow, ask or deny, and here it is `"ask"`.
3. **A person decides.** The client awaits its own `approvedByUser(event.name, event.input)`.
4. **The decision is sent.** The confirmation goes out before any tool work begins.
5. **The tool runs, if approved.** The client calls its own `callTool` and sends the result. A rejected call ends at step 4.

```typescript
const approved = await approvedByUser(event.name, event.input);
await client.beta.sessions.events.send(session.id, {
  events: [{ type: "user.tool_confirmation", tool_use_id: event.id, result: approved ? "allow" : "deny" }],
});
if (approved) {
  await client.beta.sessions.events.send(session.id, {
    events: [{
      type: "user.custom_tool_result",
      custom_tool_use_id: event.id,
      content: [{ type: "text", text: await callTool(event.name, event.input) }],
    }],
  });
}
```

`event.id` appears twice under different keys: as `tool_use_id` in the confirmation and as `custom_tool_use_id` in the result.

Step 3 holds a weakness. An interrupt can close the call before the tool starts, for instance while the person is still deciding, and this simple loop runs the tool anyway. The Managed Agents reference custom tool loop, which tracks each call's state from the session's events and needs `@anthropic-ai/sdk` 1.19.0 or later, handles that case.